**Q: A teammate sent me a Claude Agent SDK snippet that opens a V2 session and never shuts it down. I assumed sessions always need manual cleanup. Did they forget something?**

Look at how the variable is declared. In the V2 Session API (the `unstable_v2_*` functions), a session made with `unstable_v2_createSession()` closes automatically when it is declared with `await using`. This TypeScript therefore needs no cleanup line:

```typescript
// Create session (auto-closes with await using)
await using session = unstable_v2_createSession({ model: 'sonnet' });
await session.send('Hello!');
for await (const msg of session.stream()) { /* ... */ }
```

The condition matters: the automatic closing comes with the `await using` declaration. If your teammate's snippet begins with those two keywords, nothing is missing.